The outbound proxy at a ferry scheduling company attaches secrets to requests, and it knows only one pattern: an `authorization: Bearer` header. A developer wonders whether she must extend it before calling the Admin API on Claude Platform.

She doesn't need to, since all three Admin API credentials work in that header:

* A Console Admin API key, which starts with `sk-ant-admin...`, goes in `x-api-key` or `authorization: Bearer`.
* A personal key or service account key scoped to the organization also goes in either header.
* An access token with the `org:admin` scope goes in `authorization: Bearer`.

What matters more is which credential the proxy holds. The service-account, federation-issuer, and federation-rule endpoints accept only the `org:admin` access token, so neither type of key works there. By default, the same restriction covers sensitive actions in a Claude Console organization, such as inviting a member.